A Claude Code session can be eligible for its organization's server-managed settings and still end up without a fresh copy, either because Claude Code couldn't fetch them or because it couldn't apply what the server sent back. People working interactively, or in Claude Desktop's Code tab, are told about both kinds of failure by the same warning, the one known as "Remote managed settings failed to load".